After a hand edit to a design in Claude 3D Builds (a beta feature on Pro, Max, and Ultra plans), the steps for making it may no longer match the design. A click on "Update" gets Claude to refresh them. Those steps live in the view that shows the required parts and can hold files for making them, named Build it, which comes with every design. When no assembly steps appear, ask Claude for them in the chat.